**Email address of directory-managed users**

Directory-managed users in Claude for Government are people whose accounts the agency's directory manages through SCIM, the protocol that pushes users and groups from an identity provider. For them, the email address displayed in Claude for Government is kept in step with the directory. The email contained in the sign-in token is ignored.